**Tool call test exemptions before a CA revocation**

The tool call test exemption on a Claude Enterprise MCP tunnel covers two kinds of install: one that serves no requests, and one whose certificate authority (CA) is revoked or expired. Such an install needn't pass the test that other installs must pass on the CA that stays, yet its CA remains on the in-use list. Revocation also requires that no CA replacement be under way, and a replacement that stopped at the limit of two CAs isn't counted as under way. Research preview tunnels need release 3.0.0 or later.